Claude Sonnet 5.6 and Claude Fable 5.1 each have preserved thinking on all listed platforms but one. The feature determines whether the model can use a thinking block that your code sends back from an earlier turn. For Claude Sonnet 5.6, the missing listing is Amazon Bedrock, as distinct from Amazon Bedrock (bedrock-runtime), which does list it. For Claude Fable 5.1, the missing listing is Microsoft Foundry (hosted on Azure), while the Anthropic-hosted Foundry offering includes it.